After the grader has accepted a report and the session has gone idle, a Claude Managed Agents (beta) client still has to fetch the file. Outcomes, the rubric-graded tasks that produce such reports, share the retrieval route of every other session's outputs. The agent left the report in `/mnt/session/outputs/` (a directory that self-hosted sandboxes do not have), and the Files API exposes it when the request is scoped to the session. That scoping is `scope_id=session.id`, which `files.list` supports only with the beta header `managed-agents-2026-04-01`.